Each refine step of the math-proof `siege` skill keeps a copy of the draft it receives. The judge first saves the incoming draft as `DIR/judge/{S}_previous_proof.md`, where `{S}` is the step name, and only then rewrites `DIR/proof.md` in full. For the step `refine_2` the saved file is:

```
DIR/judge/refine_2_previous_proof.md
```

The judge also rewrites `DIR/notes.md` and replies in under 150 words.